Three separate tools at a commercial bakery chain read Claude security data: a change log, a pass/fail board, and a list of who vouched for each setting. The developer has been guessing at permissions for each key.

All three read Security posture data (claude.ai's comparison of settings with Anthropic's recommended controls) through the Compliance API, and each maps to scopes on a Compliance Access Key:

| Tool | Data | Scope |
| --- | --- | --- |
| Change log | Activity Feed activities | `read:compliance_activities` |
| Pass/fail board | Results endpoint | `read:compliance_org_data` |
| Who vouched | The endpoint's `attested_by` | `read:compliance_org_data` and `read:compliance_user_data` together |

As an alternative, `read:org_audit` on its own covers every row. The `attested_by` field holds the user ID of the person who attested, where the endpoint returns it, and that ID is personal data.